The SEC Filings Data Extraction Reference of the 3-statement-model skill, in Anthropic's anthropics/financial-services repository, maps a filing's Consolidated Balance Sheets to model lines. On the asset side, Cash and cash equivalents becomes Cash, "Accounts receivable, net" becomes AR, Inventories becomes Inventory, "Property, plant and equipment, net" becomes PP&E (Net), and Total assets becomes Total Assets. Accounts payable maps to AP, Short-term debt or Current portion of LT debt to Current Debt, and Long-term debt to LT Debt. Retained earnings maps to Retained Earnings and Total stockholders' equity to Total Equity.